A new operations coordinator at a furniture wholesaler has been given access to Claude and wonders which parts of his week he could pass along.

Anthropic's Claude product overview lists a wide range. Routine work includes updating metrics and consolidating feedback or data to surface what needs a person's opinion, while large projects include audits. Other common uses are first drafts and editing, briefs created from meeting notes or account records, reconciling data from different sources into a spreadsheet or dashboard, and pulling information into slides and presentations.

His weekly metrics update and his pre-call account briefs both fit that list. If he is unsure where to start, the overview suggests asking Claude. For coding, it directs users to Claude Code.